The prefix-match rule is the main pitfall of prompt caching in the Claude API. A prefix is the leading part of a request's prompt, and the cache matches it byte for byte. A change to even one byte, at any position in the prefix, invalidates everything that comes after that position. A timestamp from `Date.now()` written into a TypeScript system prompt is one such change, since it differs between requests and so invalidates the content that follows it.